**When enabling Claude Code sign-in takes two switches**

Most organizations let developers sign in from Claude Code by turning on a single Enterprise Admin Console switch, **Allow sign-in from Claude Code in terminals and IDEs**. Some need two switches on, either for one group or for the whole organization. This applies where the gateway or Amazon Bedrock proxy has its sign-in flow set to `broker`. Those administrators replace the usual action with **Turn on both switches**, the final step of the procedure called "Allow browser sign-in where your gateway uses the Entra broker".